**Two minutes, two files, one directory**

Replacing the sample server API key of self-hosted Claude Managed Agents on Docker Compose comes down to those counts. The default 2-minute wait lets sandboxes save memory store files once clients and workers stop; it equals `CMA_SANDBOX_MAX_IDLE` in the running release's `.env` plus 1 minute. The two files are the old and new `.env`, each needing `CMA_SERVER__API_KEY`. The directory belongs to whichever release is running, the new one if you've upgraded, and there you save logs and run `docker compose up -d`.